After two days of testing, Hannah, a senior support specialist at a payments startup, is certain that a rounding error on refunds is a defect in the code. She wants the developers to act on it without sending back a list of questions.

This handoff is the L2 → Engineering path in the customer-escalation skill, which belongs to Anthropic's customer-support plugin. L2 stands for senior support, and the receiver is the engineering team for the relevant product area. The path applies to a confirmed bug, an infrastructure issue, a needed code change, or a problem that requires system-level investigation.

The skill lists five items to include: full reproduction steps, environment details, logs or error messages, business impact, and the customer timeline. Hannah therefore writes out how to trigger the error, where it happens, the exact messages, what it costs the business, and when the customer reported what.